**Q: Caching and streaming are known speedups. Surely I can turn them on in my Claude API app and mark the ticket done?**

Not on reputation alone. Workloads differ, so caching, streaming and limits have to pass the same test as any other latency change. Two pieces of evidence are required before one counts as a win. First, your project's eval (its test of answer quality) has to show that quality held. Second, a measurement has to show that the wait actually fell on your workload.

The claude-api skill's `/claude-api latency-optimize` workflow treats this as a fixed rule. If you have no eval, the change stays a proposal and its timings carry the label "quality not checked".